Sales Analytics Agent is a plugin listed on the Claude marketplace. According to its listing, it helps a user prepare for a Salesforce pipeline review. It addresses three questions ahead of that review: what is open, what changed, and which deal to discuss first. The plugin includes a skill called salesforce-ask, which guides these reviews.